**Q: Which tools does Claude get from the Mobbin integration? I need the exact names.**

The Mobbin connector, which links Claude with Mobbin's UI (user interface) and UX (user experience) design references, provides three tools. Its Claude marketplace listing names them as follows:

- `search_flows`
- `search_screens`
- `search_sections`

Each name begins with `search_`, followed by flows, screens or sections. That naming matches the connector's stated purpose, which is to help users better research and explore UI and UX design ideas. Mobbin's references cover mobile apps, web apps and websites.